By late afternoon, a greenhouse monitoring agent is carrying hundreds of morning sensor readings in its conversation, none of which affect what it decides now. The developer wrote a script that deletes old messages wholesale, but that also erases the shape of the exchange.

Context editing, a beta feature of the Claude API, fits this case. It clears stale tool results and thinking blocks from the transcript as a long-running agent accumulates turns. It suits agents whose old tool outputs are no longer relevant and keeps the transcript lean without losing the conversation structure.

Call `client.beta.messages.*` with beta `context-management-2025-06-27` and put `clear_tool_uses_20250919` in `context_management.edits` as the strategy type. Claude Opus 5.6 and Claude Sonnet 5.6 get no warning before tool results are cleared, so test that they save what they need to memory in time, or list the tool in `exclude_tools`.